**Am I right that the copyright license in the k12-teacher-skills CLA can't be taken back once I grant it?**

You are right. Section 2 of the Individual Contributor License Agreement (CLA) v2.2 for Anthropic's k12-teacher-skills project describes the copyright license as perpetual, worldwide, non-exclusive, no-charge, royalty-free and irrevocable. Subject to the agreement's terms and conditions, you grant it to Anthropic, PBC and to recipients of software distributed by Anthropic. It allows them to reproduce, prepare derivative works of, publicly display, publicly perform, sublicense and distribute your Contributions and such derivative works.